Two "done" sign-offs were saved on the same afternoon at a dental-supplies wholesaler, yet the developer's checklist app ticks only one of them.

The app pulls Security posture results from the Compliance API, where such a sign-off is an attestation with the value Completed. Its effect depends on the kind of control. The ticked item is a manual control: with Completed in effect, it gets `status` `attested_completed`, `rating` `passed`, and a visible `attestation` object.

The unticked item is an automatic control, one whose setting is checked against a recommended value. There, Completed is never shown and `attestation` stays `null`. If the check passes, its own `status` is kept. If the check fails, the result is `status` `failed` and `rating` `failed`, even where the check alone would say `review`. The Security posture page displays that same control as Passed, so the app and the page will differ.